**What did Anthropic actually add to artifacts in June 2025?**

Anthropic introduced two things on June 25, 2025. The first was a dedicated space in the Claude app for viewing artifacts, which are the apps, tools and games that Claude creates from an idea described in conversation. The second was the ability to embed AI capabilities directly into an artifact. With AI built in, an artifact becomes an interactive, AI-powered app that people can use and share. Anthropic published the announcement under the title "Turn ideas into interactive AI-powered apps."